Claude Models on Google Cloud (Anthropic managed) supports scheduled deployments, the beta Claude Managed Agents feature that starts agent sessions on a cron schedule. On this platform, a deployment keeps running after its creator's Google Cloud access is revoked. Stopping it takes an action on the deployment itself: pause it or archive it. The Python SDK offers both:

```python
client.beta.deployments.pause(deployment.id)    # suppresses scheduled triggers
client.beta.deployments.archive(deployment.id)  # terminal
```